An AWS request that the Claude Code sandbox proxy can't re-sign, and that carries a masked pair's placeholder access key ID, can end in two ways. The proxy can fail it, which is the `"deny"` value and the default for streaming uploads, presigned URLs, and SigV4A signatures alike. Alternatively, the proxy can send it on under the placeholder signature so that AWS rejects it and the tool sees that rejection, which is `"passthrough"`. The choice is made per form in `sandbox.credentials.sigv4`, a user or managed setting with the keys `streaming`, `presigned`, and `sigv4a`.